**I've got a database running on localhost and a folder of project files on my laptop. What's the way to let Claude work with them?**

Use a desktop extension, the type of connection that goes through the Claude Desktop app and runs locally. It is the right fit whenever the tool lives on your own computer, whether that is a local file or folder, a database on localhost or a desktop application. Plan around the limit on where it works: a desktop extension is available in Claude Desktop and Claude Code only, so your database and folder won't be reachable through it from Claude on the web or on mobile.